**OpenTelemetry export and verification evidence**

The OpenTelemetry export of Claude sessions leaves out prompts, responses, and tool output by default. Claude Academy's AI-native SDLC playbook notes this when discussing where verification evidence, such as the output of `make test`, is logged. An organization whose observability stack needs that evidence too should review the content logging settings. Those settings come with two cautions: they can capture sensitive data, and they can truncate long output.